Connecting an unlisted tool follows a set order in Anthropic's Small Business plugin, according to its report-pack skill: the connector directory is checked first, and Zapier is the route otherwise. Hand-building against a raw API is never done. The skill that works this way is `build-connector`, which report-pack has Claude offer when the owner wants a tool that isn't yet connected or listed.